The `--identifier-uris` option of `az ad app update` sets the identifier URI of a Microsoft Entra app registration. For the registration that represents the Claude API audience in Workload Identity Federation, pass the `api://<APP_ID>` form, which Entra accepts everywhere. An `https://` URI is limited to verified domains of your own tenant, so `https://api.anthropic.com` cannot be registered in most tenants. Here `APP_ID` holds the registration's client ID.

```bash
az ad app update --id "$APP_ID" \
  --identifier-uris "api://$APP_ID" \
  --set api.requestedAccessTokenVersion=2
```